**Q: Tool list for Claude's Coursera connector? Exact names, please.**

The Coursera connector for Claude provides six tools, as shown on its Claude marketplace listing:

- `coursera_roleplay_practice`
- `search_courses`
- `search_videos`
- `search_hands_on_learning`
- `get_course_material`
- `coursera_learning_canvas`

Three of the names begin with `search_`, two begin with `coursera_`, and one, `get_course_material`, begins with `get_`. The connector as a whole brings an organization's Coursera catalog into Claude conversations. It lets users discover courses, short videos, hands-on projects, learning paths and certificates, and its listing says it also generates practice scenarios such as professional role plays.